# Adapting an existing Python tool router for computer use

A Python application that already routes Claude's tool calls needs four changes to support the `computer_toolset_20260801` toolset on the Messages API. The steps apply when the application handles calls itself; the Python and TypeScript SDKs also have a computer toolset class, in beta.

**1. Extend the `tools` array.** The toolset sits beside other tools. With a model such as `claude-opus-5-6`, the text editor and bash tools are its typical companions.

```python
tools = [
    {"type": "computer_toolset_20260801"},
    {"type": "text_editor_20250728", "name": "str_replace_based_edit_tool"},
    {"type": "bash_20250124", "name": "bash"},
]
```

**2. Route on two fields.** A computer call puts the member tool (the specific action, such as `left_click`) in `name` and adds `"toolset_name": "computer"`. Dispatch on both together.

**3. Copy `toolset_name` into the result.** The API rejects a member's `tool_result` that lacks the field or names another toolset than its call did.

**4. Pick the content type by member.** `screenshot` and `zoom` return an image. Other members need only brief text such as `OK`, and `cursor_position` gives its coordinates as text.

The function below builds a success result from a block held as a dictionary. `desktop.run` stands for the application's own code, returning base64 PNG data for image members and text otherwise.

```python
def computer_result(block, desktop):
    output = desktop.run(block["toolset_name"], block["name"], block["input"])
    if block["name"] in ("screenshot", "zoom"):
        content = [{
            "type": "image",
            "source": {"type": "base64", "media_type": "image/png", "data": output},
        }]
    else:
        content = [{"type": "text", "text": output or "OK"}]
    return {
        "type": "tool_result",
        "tool_use_id": block["id"],
        "toolset_name": block["toolset_name"],
        "content": content,
    }
```

Call it for each computer block in order, never concurrently, and stop running blocks once one fails.